**Q: So I have the ID of one file in the Claude API's beta Files API, and I'd like information about that file without pulling down the file itself. What's that operation called, and how do I request it?**

That operation is named Get File Metadata. In the beta Files API, a file's metadata is retrieved with a `GET` request to `/v1/files/{file_id}`, with the file's ID in place of `{file_id}`:

```
GET /v1/files/{file_id}
```

The path ends at the ID. Appending `/content` turns the request into Download File, and dropping the ID leaves `GET /v1/files`, which is List Files.